The Pollen Forecast widget belongs to the Tomorrow.io Weather MCP App, a plugin listed in the Claude marketplace that displays interactive weather visualizations in Claude conversations. It reports pollen levels in three categories: tree, grass and weed. The app's listing gives allergy planning as the widget's purpose. Pollen Forecast is one of the eight widgets that the app offers.